**Q: What goes into the jurisdiction note when claude-for-legal reviews IP clauses?**

Step 5 of the `/ip-clause-review` skill, in the ip-legal plugin of Anthropic's claude-for-legal repository, starts from the view that IP rules vary by jurisdiction in ways that change the outcome. Claude is told to flag whether the agreement implicates any of four topics: moral rights, work-for-hire, implied license, or patent indemnity exclusions. The note must also state which jurisdiction governs the agreement. Finally, it reports how the practice profile classifies that jurisdiction: standard, escalate, or never. The practice profile is the team's configuration file, written by the plugin's cold-start interview and stored at `~/.claude/plugins/config/claude-for-legal/ip-legal/CLAUDE.md`.